While moving a game studio's patch-notes agent onto the studio's own machines, an engineer lists the tools that his worker process must now provide. He has shell commands and file reading covered, and he begins sketching a page downloader and a search client as well.

Those last two pieces are unnecessary in Claude Managed Agents. The prebuilt toolset `agent_toolset_20260401` includes `web_search`, which searches the web, and `web_fetch`, which retrieves content from a URL. Both run on Anthropic's servers whatever the environment type. In a `self_hosted` environment the worker supplies and runs the file and bash tools, while the two web tools stay with Anthropic, just as they do for `cloud` environments.

He turns on the one that the job needs in the toolset's `configs`:

```json
{
  "type": "agent_toolset_20260401",
  "configs": [
    { "name": "web_fetch", "enabled": true },
    { "name": "web_search", "enabled": false }
  ]
}
```